**Nobody on my team remembers revoking anything, so how can a refresh of our linked cloud account say "Couldn't verify access"?**

Removal is only one of three explanations. When a refresh in Anthropic's Verification Portal returns that message, any of these might be true:

- The access was removed.
- The access was set up in a way that the portal no longer accepts.
- The access was never set up.

So the message can appear without anyone having revoked anything. One remedy covers all three cases: on the **Linked accounts** page, click **Link account**, enter the same account (the project ID for Google Cloud), run the setup shown, click **I've granted access**, and then **Verify**. The link stays in place in the meantime.